An internal dashboard for a moving company should let staff browse what the dispatch agent has remembered and how each note changed. The developer is sketching screens and needs to know how the data nests.

Memory in Claude Managed Agents (public beta) has three levels, each with its own ID prefix. At the top is the memory store, `memstore_...`, which is scoped to a workspace and is the object attached to sessions through `resources[]`. Inside a store are memories, `mem_...`, each one a text file addressed by `path` and limited to 100KB. Beneath each memory are memory versions, `memver_...`, immutable snapshots made on every mutation, with an `operation` of `created`, `modified` or `deleted`.

The dashboard maps onto this directly: a first screen shows the workspace's stores, a second shows one store's memories, and a third shows the version history of a single memory.